**Decision guide: which Claude Code telemetry analysis to run**

"A quickstart to measuring the return on your Claude Code investment", by Kashyap Coimbatore Murali in Anthropic's claude-code-monitoring-guide GitHub repository, offers pseudocode for five sample questions. They cover ROI per developer, the link between tenure and effective usage, pay-as-you-go versus subscription plans, where developers get stuck, and the effect on MTTR (average resolution time) for bug fixes. The billing and friction analyses are set out below.

**If the decision is about billing,** use the subscription analysis.

- Establish the baseline by summing `claude_code.cost.usage` across the last 30 days.
- Count active users, meaning distinct `user.account_uuid` values where `claude_code.session.count > 0`.
- Multiply that count by the guide's monthly per-user prices: $20 for Claude Pro at 1x capacity, $100 for Claude Max 5x, and $200 for Claude Max 20x.
- Check capacity needs with `claude_code.token.usage`, from which the pseudocode works out average tokens per user per month and the number of users who would go over the Pro tier limit.
- Subtract the recommended tier's cost from the current monthly cost to get projected savings.

**If the concern is friction,** look for three problem patterns.

- Sessions that run longer than 30 minutes and have `claude_code.commit.count == 0` are flagged as long and unproductive.
- More than 10 `claude_code.code_edit_tool.decision{decision="reject"}` events, grouped by developer and tool, mark a tool rejection hotspot.
- Counts of `claude_code.api_error`, grouped by error and model, reveal API error patterns.

The guide notes that its metrics and examples come from limited sample data and hypothetical scenarios.